It would be a mistake to conclude that nothing an agent writes executes inside `cma-server` just because the server of self-hosted Claude Managed Agents leaves shell and file tools to workers. Agents can also author scripts that run within the server process itself, with no sandbox around them. You don't need to switch this on, since it is active by default, and that is why you should check how it operates on your server. The feature is dynamic workflows.